Making the case for Claude Enterprise spend means showing the spend and the work it went toward side by side, through three questions in order. First, how much are we spending? A trend says more than a total, and a view by team says more than an average. Second, what is it going toward? Smart reports cover workstreams and output types, and surveys cover what members say changed. Third, does this spend make sense for us? The mix of work may take time to settle, so a specific person or team should review the numbers regularly.